A Claude Code session can come up fullscreen even though the `tui` setting or `CLAUDE_CODE_DISABLE_ALTERNATE_SCREEN` asks for the classic renderer. The classic renderer would offer neither mouse handling nor scrollback inside the alternate screen buffer, which is where a terminal goes when it attaches to display such a session. The sessions in question are background sessions opened through `claude attach` or agent view, and they use the research preview fullscreen rendering every time.